**I'm new to this. Our site has a visibility problem in Google AI Overviews and I don't know where to begin. What would help?**

Look at `aio-diagnosis-triage`, a skill in the AEO & AI Overview Optimizer plugin that Automations.app lists in the Claude plugin marketplace. It takes a specific AEO or Google AI Overview visibility problem and prioritizes it as one of five kinds of investigation: eligibility, relevance, accuracy, measurement or business outcome. The listing presents this approach as an alternative to guessing at ranking fixes. Because the skill is described as working on a specific problem, the input is a particular visibility issue, and the result is a prioritized type of investigation for it.